**Design note: time and cost for a Claude Opus 5.6 build agent**

Our agent calls the Claude API with Claude Opus 5.6 and runs test suites that often last longer than five minutes. Long commands hurt in two ways, and each has its own remedy.

*Cache expiry.* The prompt cache lasts 5 minutes by default. Claude Opus 5.6 can be more inclined to launch long commands or tests, and the cache can lapse before one finishes. Since our commands outlast the default, we use the 1-hour cache duration. Anthropic's testing found that it lowered the cost of long-command tasks by about 20–25 percent. Writing to the 1-hour cache is more expensive, however, so we choose the duration per workload instead of switching everything.

*Elapsed time.* Claude Opus 5.6 can sit for a long while on tests, builds, and scripts. Our harness therefore injects a reminder, as a system message, after any command that exceeds 15 seconds. The reminder asks the model to make slow commands finish sooner without skipping checks. It is rate-limited to one per minute, and earlier reminders are never removed from the history.

We considered placing that reminder in the system prompt. Anthropic's figures decided against it: about 8 percent time saved there, versus about 15 percent as a system message. The system message version kept quality similar and raised cost a little, which we accept.